**Q: If I switch off traces on a Claude API telemetry destination for a while, will I have to reconfigure everything when I switch them back on?**

No. A telemetry destination in the Claude API (beta) is an OpenTelemetry collector endpoint registered for your organization, and its boolean `traces.enabled` controls whether it receives traces. Setting that field to false leaves the rest of the configuration in place: the destination keeps its other settings, such as its content mode, its traces URL and its content size cap. When you read the destination, check `traces.enabled` to see whether it is set to receive traces. The value defaults to true when you create a destination, and it cannot be null.